A solar installer's panel-layout estimator already sends Claude Opus 4.5 a token allowance for reasoning. The company is moving to Claude Platform on AWS, and the developer worries that he'll have to strip the allowance out on moving day.

He can keep it. The setting is extended thinking (`thinking.type: "enabled"` with `budget_tokens`), and through the Messages API it is available for Claude Opus 4.5 and Claude Haiku 4.5 on five offerings: Amazon Bedrock (bedrock-runtime), Claude Platform on AWS, Claude Models on Google Cloud (Anthropic managed), Claude Models on Google Cloud (Google managed) and Microsoft Foundry hosted on Anthropic.

The other Amazon Bedrock offering and Microsoft Foundry hosted on Azure list only Claude Haiku 4.5. The feature itself is legacy: on those five offerings it is deprecated for Claude Opus 4.6 and Claude Sonnet 4.6, and Claude 4.7 and later models answer it with a 400 error.